Requests that a Workspace sent earlier are untouched when a zero data retention organization on the Claude API turns on retention for it, because the change covers only requests sent afterward. For those new requests the effect is normally immediate, with a delay of up to an hour in rare cases. This timing describes the Claude Console's 30-day data retention setting for Workspaces.